**Q: I'm writing our rollout checklist for an MCP tunnel in Claude Enterprise. Can "CA upload succeeded" be the step that marks certificates as verified?**

No, that step is too weak to stand alone. A successful upload does not prove that your certificate authority (CA) meets all of the certificate requirements. One known example is an intermediate CA: it fails the requirement for a private, self-signed root, yet it uploads without an error, and each request then fails when the tunnel has no other CA.

Keep the upload on the checklist, and add a further step: check any server certificate that you issue from that CA. Comparing the CA itself against the requirements for type, validity, signature, key, and extensions belongs on the list too.